Ten minutes, one install and one real task make up the entire request that a sponsoring executive sends to engineers during a Claude Code rollout. The suggested task is a bug the engineer has been putting off, or "walk me through how [module] works." Feature overviews and frequently asked questions are left out on purpose, since the standard announcement and the `#claude-code` channel cover the how. In the Claude Code communications kit, this pared-down message is the executive sponsor send.